**The Feature tab in Zoom Marketplace for local development**

The Feature tab of an app in Zoom Marketplace (marketplace.zoom.us) holds the URLs that point a Zoom App at a local server through ngrok's HTTPS tunnel. The Zoom plugin's Zoom Apps SDK Debugging Guide fills it in this way. Under Zoom App, the Home URL is `https://xxxxx.ngrok.io`, and the optional Share URL is the same address. Under OAuth Redirect URL, the Redirect URL for OAuth is `https://xxxxx.ngrok.io/auth`, and `https://xxxxx.ngrok.io` is added to the Allow List.